An online auction house is adding a bidder-help assistant built on the Messages API, and it picks Claude Fable 5.2. In the planning meeting, one engineer suggests putting the traffic on Priority Tier and another suggests fast mode. The developer is asked which of the two the model actually allows.

Only fast mode is an option. Priority Tier supports neither Claude Fable 5.2 nor Claude Mythos 5.2, so that item comes off the plan. Both models do support fast mode in Messages API requests, which is how this assistant calls Claude.

Two cautions apply. Fast mode's platform availability is listed for each model separately, so the developer confirms that it covers Claude Fable 5.2 on the platform the company uses. Also, a Claude Managed Agents agent moving to these models must have `speed: "fast"` removed from its `model` object.